Twenty results per page is what the Claude API returns by default when listing a service account's workspaces. Any page size from 1 to 100 can be requested through the optional `limit` query parameter, although a first page requested at size 1 may contain as many as 2 entries. Moving on to the following page means taking the opaque cursor in the last response's `next_page` and sending it as the optional `page` query parameter. Both parameters belong to List Workspaces For Service Account, `GET /v1/organizations/service_accounts/{service_account_id}/workspaces`.